**Does Claude Code read all of my skills in full every session? We have dozens across our monorepo.**

No. A skill is a set of instructions in a `SKILL.md` file under a `.claude/skills/` directory, and Claude Code loads it on demand. To choose one, Claude reads the name and description of every skill it has discovered. The full body is loaded into context only for the skill it picks; the others stay out.

The cost that does grow with your repository is the list of names and descriptions. When a monorepo spreads skills over many package directories, that list can become large, and Claude has to decide from it. Short descriptions and sensible placement of skills are the ways to keep that list small.